Several brands share one Claude deployment at a hotel group, each with its own workspace. A developer wants a sortable list of flagged messages showing when each happened and which brand sent it, without opening the prompts.

Enterprise Frontier Safeguards (beta) stores each flagged message that Anthropic has a copy of as a Transcript, a JSON copy tied to a Safety Case (a request to investigate). Alongside `request` and `response`, it has these fields:

- `id`: the message ID
- `request_time`: when Anthropic recorded the message
- `organization_uuid` and `workspace_uuid`: the organization and workspace that sent it
- `source`: where the message came from
- `schema_version`: the format's version

The brand lookup needs care. `workspace_uuid` is the workspace's UUID, not its `wrkspc_` ID, so the lookup must be keyed by UUID. The value is `null` when the message names no workspace, and the list needs a fallback label for those rows.